**Q: There's a person named on a Schwab money-movement instruction for my client's account. I can treat that name as the account's beneficiary, can't I?**

No. A name on a money-movement instruction is the payee of that instruction and is never an account's beneficiary. According to the Schwab read rules in Anthropic's Claude for Financial Advisors plugin, Schwab reports no account beneficiaries at all.

When a read of Schwab has beneficiary fields to fill, the rules tell Claude to mark every one of them with this text: "— not available (Schwab doesn't report account beneficiaries)". A payee's name does not go into those fields.